On a workspace's Data retention page in the Claude Console, the **Sealed Safety Data storage** setting picks which bucket in your cloud account receives that workspace's encrypted prompts, responses, and model reasoning. A workspace can't be on Enterprise Frontier Safeguards (EFS, in beta) without such a bucket. The selected bucket is known as the Safety data bucket, and the arrangement of holding this data in your own account is called customer-owned storage.